After updating `third_party/openshell/proto` in the openshell-policy quickstart from claude-quickstarts, one module needs a fresh reading, because any new endpoint field that comes in with the regenerated client is dropped before the proof runs. Without regeneration the behaviour is stricter: a message from a newer OpenShell gateway, carrying a field unknown to the vendored proto, is refused. The module responsible is `convert.py`, which covers each field of the OpenShell 0.1.2 endpoint message by its name.